Anthropic's Founder's Playbook advises founders to debrief with Claude after each customer interview during the Idea stage, the phase devoted to validating a problem before building. The founder feeds Claude the notes from the conversation and asks it to identify three things: what confirmed the hypothesis, what challenged it, and what was genuinely surprising. The guide places this debrief under post-interview analysis and ties it to every individual conversation.